A developer building a recipe assistant for iPhone wants the app to talk to Claude straight from the phone. Her first plan was a small relay server whose only job would be hiding an API key, and she would rather not run it.

App Attest removes that server. Each installation proves to Anthropic that it is a genuine, unmodified build and receives a 1-hour access token billed to her workspace.

The setting lives in the Claude for Foundation Models Swift package, Anthropic's library for Apple Foundation Models. She creates an app integration in the Claude Console, copies its client ID (`clid_...`) from the **Overview** tab, and passes it to `.appAttest(clientID:)`. The package handles attestation and token renewal, so she writes no attestation code.

The package is in beta and requires the OS 27 betas. App Attest needs a physical device with a Secure Enclave and works only for requests to `api.anthropic.com`.